A `str_replace` request from Claude's text editor tool is completed by the developer's application in three moves. It extracts the file path, the old text and the new text from the tool use request, performs the replacement in the file, and returns the results to Claude through the Messages API. After examining and possibly editing the files, a model such as claude-opus-5-6 closes the workflow with a complete explanation of what it found and what changes it made.